`thinking: {type: "between_tools"}`, the way to turn thinking off on Claude Sonnet 5.5, has its own set of Claude API 400 errors. It fails at effort `xhigh` or `max`, where the fix is `high` or below, or enabling thinking. It fails when `display`, `budget_tokens` or `block_binding` is sent beside it, and on a per-message effort change. Any other model returns 400 `"thinking.type.between_tools" is not supported for this model.`

A valid combination:

```json
{
  "model": "claude-sonnet-5-5",
  "thinking": {"type": "between_tools"},
  "output_config": {"effort": "high"}
}
```